**I heard parent keys can't touch anything project-related in cost reports. True?**

That's too broad. On the Claude usage and cost endpoints (beta, header `analytics-usage-cost-2026-08-24`), a parent organization's key reports across its child organizations, and it can work by project in two ways. It can group with `group_by[]=claude_project_id`, or filter with `claude_project_ids` (curl: `claude_project_ids[]`; java: `claudeProjectIds`; php: `claudeProjectIDs`; csharp: `ClaudeProjectIds`; go: `ClaudeProjectIDs`).

One condition applies: every organization that the request reads must have access to project tags, or the request returns a `400` error. What you heard is accurate for the tags themselves. Grouping or filtering by project tag with a parent key returns a `400` error.